**Q: I send everything through Klaviyo. My understanding is that Anthropic's Marketing plugin tailors its email sequence advice to the platform once it's connected. Correct?**

That is correct. When an email marketing tool such as Klaviyo, Mailchimp or Customer.io is connected, the plugin's `email-sequence` skill gives Claude three instructions. It should explain how to set the sequence up as a flow or automation in that platform. It should note platform-specific features to use, with smart send time, conditional splits and A/B testing given as examples. It should also map the sequence's branching logic, meaning the alternate paths that recipients take based on engagement, to the concepts of the platform's visual flow builder.